**Approving a spend limit increase via the Claude API. Want $500. Send `"amount": 500`?**

Send `"50000"`, as a string. On the Approve Spend Limit Increase Request endpoint (`POST /v1/organizations/spend_limit_increase_requests/{spend_limit_increase_request_id}/approve`), the `amount` body parameter is the requester's new per-user spend limit, written as a string that holds a non-negative integer in the currency's minor units. For USD the minor unit is the cent, so `"50000"` is $500.00, and `"500"` would be only $5.00. The value has no decimal point and is quoted in the JSON:

```json
{
  "amount": "50000",
  "period": "monthly"
}
```

That body sets the member's limit to $500.00 per month in an organization billed in USD.